The operations lead at a trade association wants his staff to start asking Claude about their annual show next week. Before he announces anything, he needs a list of what has to be in place so that the connection to their event platform can be used.

The RainFocus connector for Claude requires a RainFocus account with Integration Suite access and a configured MCP Profile. An account alone is therefore not enough. The reason lies in how the connection works: Claude reaches RainFocus event data through MCP Profiles, the OAuth-secured AI agent connectivity layer within RainFocus Nexus, and that layer is configured through the Integration Suite. His checklist comes down to confirming that the association's RainFocus account has Integration Suite access and that an MCP Profile has been configured.